Numbers from a user's linked accounts can reach strangers when a Claude chat is shared openly. Whoever holds the link can read account figures in both sides of the conversation, the user's messages and Claude's replies, and can view any chart or artifact Claude produced with its figures intact. This happens when Claude drew on linked accounts in Personal Finance and the chat sits behind a public link, the sharing option on Free, Pro, Max, and Ultra plans.